**After I create a Zoom meeting, the response gives me both a join link and a separate start link, correct?**

Correct, going by the sample create-meeting response in the rest-api skill of the Zoom plugin for Claude, in anthropics/knowledge-work-plugins. It contains a `join_url` of the form `https://zoom.us/j/{id}` and a `start_url` of the form `https://zoom.us/s/{id}?zak=...`. The sample also has two identifiers for the meeting, a numeric `id` and a string `uuid`, along with `host_id`, `topic`, `type`, `start_time`, `duration`, `timezone`, `created_at` and `settings`. An excerpt of the sample:

```json
{
  "id": 93123456789,
  "uuid": "xyzAbC1234==",
  "join_url": "https://zoom.us/j/93123456789",
  "start_url": "https://zoom.us/s/93123456789?zak=..."
}
```